An invoice-parsing service on Cloud Run uses a single Google service account to get identity tokens for several destinations, including an internal ledger service and the Claude API. Its developer wonders whether a token meant for the ledger could also be traded for Claude access.

Pinning the audience prevents that. In Workload Identity Federation, a federation rule defines which Google-signed tokens Anthropic exchanges for access tokens. Setting `audience` in the rule's `match` block to the exact value requested from the metadata server makes the rule reject tokens issued for other consumers. The service asks for its token like this:

```text
GET http://metadata.google.internal/computeMetadata/v1/instance/service-accounts/default/identity?audience=https://api.anthropic.com&format=full
Metadata-Flavor: Google
```

The `match` block then contains `"audience": "https://api.anthropic.com"`. To confirm, the developer can decode the token and check that its `aud` claim shows that same value.